A general counsel at a hospital group is tired of reports that list every employee on leave, row after row, with no hint of which rows matter. He wants to be told what has to be done and the reason for it.

In Anthropic's anthropics/claude-for-legal repository, the `employment-legal` plugin has a skill called `leave-tracker` that describes itself this way: "Not a status board — tells you what you need to do and why." It raises alerts only for leaves that require action. Clean leaves, the ones needing no action, are still mentioned, but each is summarized in a single line.

Running `/employment-legal:leave-tracker` therefore gives him alerts with explanations for the leaves that need a decision, plus a compact list of the rest. The output is a draft that a lawyer reviews and verifies.